**Authentication and OAuth client settings for Claude custom connectors**

Authentication and OAuth client are two settings shown while adding a custom connector, which links Claude to a remote MCP server. Authentication sets how people connect to the server: "Sign in now," "Sign in when needed," or "No sign in." OAuth client sets how Claude identifies itself to the server's authorization server: "Use Claude's published identity (Recommended)," "Register automatically," or "Use your own OAuth client." Selecting "No sign in" hides the OAuth client setting.